**Code w/ Claude 2026 Tokyo: just talks, or more? Anything need booking?**

There was more than talks. The Code w/ Claude 2026 Tokyo agenda listed talks on two stages, named the Founder stage and the Builder stage, and it also included a workshop: "Tool, skill, or subagent? Decomposing an agent that outgrew its prompt", with Karan Sampath of Anthropic. Alongside those sessions, demos and office hours ran all day. The two worked differently. Attendees could drop by for a demo between sessions, while office hours called for signing up in advance.